**Showing the advisor's plan to end users**

*Hey! It would be neat to display the advisor's guidance in our UI. I've heard Opus 4.8 gives plain text. Can I attach it to any main model?*

Half right. In the Claude API advisor tool (beta), readable advice comes only from an advisor that returns plaintext, such as Claude Opus 4.8. It arrives as an `advisor_result` with a `text` field, inside the `content` of the `advisor_tool_result` block.

The limit is the executor, meaning the request's top-level `model`. Both `claude-opus-4-8` and `claude-opus-4-7` are valid advisors only for `claude-haiku-4-5`, `claude-sonnet-4-6`, `claude-sonnet-5`, `claude-haiku-5-5`, `claude-opus-4-6`, `claude-opus-4-7` and `claude-opus-4-8`. Any other executor returns `400 invalid_request_error`. With one of those seven, use:

```json
{
  "type": "advisor_20260301",
  "name": "advisor",
  "model": "claude-opus-4-8"
}
```